**Q: Our Brand Voice guidelines scored 0.80 overall. That counts as High, doesn't it?**

No, 0.80 is Medium. Tribe AI's Brand Voice plugin for Claude Cowork computes an aggregate confidence score, a weighted average of the scores for each guideline section, and then reads it against three thresholds. Scores from 0.85 to 1.0 are High, scores from 0.60 to 0.84 are Medium, and anything below 0.60 is Low. A result of 0.80 sits inside the 0.60–0.84 band, so the guidelines would need an aggregate of at least 0.85 to be rated High.